Four records can each carry a revision for the same part, and catching a mismatch means looking at all of them. Open purchase orders and sales orders show what current demand was ordered against. The ERP (enterprise resource planning) item master holds its own value, M365 metadata or the library's own record gives the document library's version, and the title block gives the drawing's. This checklist is what the `supplier-quote-request` skill in Claude for Manufacturing gives Claude to work through.